**Event classes for beta streaming in the Claude PHP SDK**

*Q: I'm moving a streaming call from `$client->messages` to `$client->beta->messages`. I assume my imports can stay, since an event is an event?*

```php
use Anthropic\Messages\RawContentBlockDeltaEvent;
use Anthropic\Messages\TextDelta;
```

Those imports need to change. The classes in `Anthropic\Messages` belong to streams from `$client->messages`. On `->beta->messages`, the Claude PHP SDK uses a different set: the event classes and the delta classes (the incremental pieces inside events) carry a `Beta` prefix and live in the `Anthropic\Beta\Messages` namespace.

Update your `use` statements and your `instanceof` checks to the `Beta`-prefixed classes from that namespace. If you also assemble the final message with `MessageAccumulator`, create it with `forBetaMessages()` instead of `forMessages()` for the beta stream.